A newly hired protocol writer at a university hospital has finished drafting how serious side effects get reported and wants to know which safety topics come next. Her team works from FDA-Clinical-Protocol-Template.md, an asset of the clinical-trial-protocol skill in Anthropic's anthropics/healthcare GitHub repository. The template is a suggested format for Phase 2 and 3 trials funded by the National Institutes of Health (NIH) and conducted under an FDA Investigational New Drug (IND) or Investigational Device Exemption (IDE) application.

After 8.3.6 Serious Adverse Event Reporting, the order is 8.3.7 Reporting Events to Participants, 8.3.8 Events of Special Interest, 8.3.9 Reporting of Pregnancy, and 8.4 Unanticipated Problems. The template asks writers to include all of its sections in the same order, so she keeps any heading that doesn't fit her trial and marks it as not applicable.